An operations lead at a wholesale distributor watches staff copy order numbers from emails into the inventory system, look up stock, and then update a second system by hand. She has seen chatbots that describe what to do, but she wants software that carries out the steps against the company's real systems.

What she is describing is an agent, meaning software built on a model that executes tasks. Amazon Bedrock lets developers build agents that execute tasks using their enterprise systems and data sources. It is a fully managed service offering foundation models from leading AI companies, including Anthropic's Claude models, through a single API. Her developers can build an agent in Amazon Bedrock that works with the distributor's inventory and order systems and draws on its data sources to complete the task.